Priya handles marketing for a chain of fitness studios. Checking every studio against every search phrase by hand takes too long, and she wants the checks to happen on a schedule that she can stop and restart.

The Local Falcon MCP server, listed as a plugin in the Claude marketplace, manages scheduled campaigns across multiple locations and keywords. It connects Claude to her Local Falcon account and provides eight campaign tools:

```
createLocalFalconCampaign
updateLocalFalconCampaign
runLocalFalconCampaign
pauseLocalFalconCampaign
resumeLocalFalconCampaign
reactivateLocalFalconCampaign
listLocalFalconCampaignReports
getLocalFalconCampaignReport
```

The first six act on a campaign: creating, updating, running, pausing, resuming, and reactivating it. The last two deal with results, with `listLocalFalconCampaignReports` listing campaign reports and `getLocalFalconCampaignReport` retrieving one. Priya can cover her studios and her search phrases through campaigns, using `pauseLocalFalconCampaign` to stop one and `resumeLocalFalconCampaign` to continue it.